A game studio wants every playtest-analysis session to start in a new Docker container. Its shell script launches the containers, but the developer can't find a per-session credential among the variables that the script receives.

On self-hosted Claude Managed Agents (beta), the `ant` CLI command `ant beta:worker poll --on-work ./spawn.sh` claims work items from the environment's queue and calls the script once for each. The credential that Anthropic issues for the session travels on standard input, as the `secret` field of the work item's JSON. The script extracts it and passes it to the worker in the sandbox as `ANTHROPIC_WORK_SECRET`. This version needs `jq` on the poller host:

```bash
#!/bin/bash
ANTHROPIC_WORK_SECRET="$(jq -r '.secret // empty')"
export ANTHROPIC_WORK_SECRET
exec docker run --rm \
  -e ANTHROPIC_SESSION_ID -e ANTHROPIC_WORK_ID \
  -e ANTHROPIC_ENVIRONMENT_ID -e ANTHROPIC_BASE_URL \
  -e ANTHROPIC_WORK_SECRET \
  your-image
```

The worker inside the container then authenticates with that value.